**How to pause a Managed Agents deployment**

To pause one specific agent deployment in Claude Managed Agents (beta), place that deployment's unique identifier in the URL and send a POST request. For a deployment whose ID is `depl_011CZkZcDH3vPqd7xnEfwTai`, the path becomes `/v1/deployments/depl_011CZkZcDH3vPqd7xnEfwTai/pause`. The identifier fills the string path parameter `deployment_id`, and the general form is `POST /v1/deployments/{deployment_id}/pause`. In the Claude API this operation is named Pause Deployment.